On March 11, 2026, Claude Code users on Bedrock, Vertex, and Microsoft Foundry saw Opus 4.6 replace Opus 4.1 as the default Opus model. The update, version 2.1.73, also addressed teams that identify models by their own provider IDs, such as a Bedrock inference profile ARN. They could link a model picker entry to such an ID with a new setting called `modelOverrides`.